A member of an investment club filters the market, gets a list of stocks that pass every test, and proposes buying the top three tonight. The idea-generation skill in Anthropic's anthropics/financial-services repository warns against reading a stock screen that way: "Screens surface candidates, not conclusions — every screen output needs fundamental work". A screen is a filter on criteria such as valuation or growth, and passing it only earns a company further study. The skill adds that the best ideas often come from intersections. Its example is a quality company at a value price due to a temporary headwind. For the club member, that suggests looking at where her filters overlap, and then doing fundamental work on the businesses before treating any of them as a decision.